Chat code that appends turns to a message list can leave its caching setup untouched from the first request to the last. After the opening request stores the full prompt, each follow-up to Claude pulls the earlier content from the cache and stores just the additions, such as the previous assistant reply and the newest user message. No `cache_control` markers need editing, because the cache point shifts to the final cacheable block by itself. This is how automatic caching, the top-level `cache_control` field of the Messages API, behaves on all platforms but Amazon Bedrock (`bedrock-runtime`).